**Q: I'm sitting for California, and I know some of our rules differ from the majority rule. If Claude isn't sure what the California rule is, does the bar-prep-questions skill just have it guess?**

No. The bar-prep-questions skill, part of the law-student plugin in Anthropic's claude-for-legal GitHub repository, tells Claude not to invent a state's rule. When the student's jurisdiction has a known divergence but Claude isn't confident of the specific current rule, it is told to flag the point:

```
[UNCERTAIN: CA's exact rule here — verify against CA-specific prep materials (e.g., your prep course's California supplement, the California Bar's released essay graded answers)]
```

The skill admits that it doesn't know every state's idiosyncrasies with confidence. Its reasoning is that a wrong California rule stated confidently costs more than flagging uncertainty.